A credit officer at a commercial lender is asked which properties look troubled, how risky they are and when their debt comes due. She looks through the Claude marketplace for a real estate plugin that deals with such questions and opens the Yardi Matrix listing. Among the tools in the Yardi Matrix plugin for Claude are three that concern risk and loans: `find_distressed_assets`, `calculate_risk_scores` and `loan_maturity_analysis`. By name, the first relates to distressed assets, the second to risk scores and the third to loan maturity. They fit what the listing says in prose, namely that Yardi Matrix can search properties by risk profile and can surface distressed assets.